An after-school math tutor finds that her students do well while every problem comes with a diagram, then freeze when the help is gone. She wants a worksheet that withdraws support on a set schedule.

Rule R7 in the math reference of Anthropic's `k12-lesson-differentiation` skill has Claude sequence each worksheet's problems by progressive cognitive demand, and it sets a fade pattern for the Below tier. The count refers to embedded scaffolds, meaning organizers, sentence supports or hint text printed with the problem. Problem 1 carries up to 2 and is the Scaffolded stage. Problem 2 carries up to 1 and is the Guided stage. Problem 3 and every later problem carry 0 embedded scaffolds and are the Independent stage. The exit ticket carries 0–1 and serves as the Mastery check.